**Just linked my Function account to Claude. There are so many lab results that I don't know where to begin. What should I ask first?**

Start broad, then narrow down. With the Function Health connector enabled, this prompt gets you a health summary from Claude:

```
Summarize my overall Function lab results
```

To decide where to focus, follow up with:

```
Which health categories are most out of range in my labs?
```

The first prompt gives you the overall picture, and the second points to the areas that may need more attention. The connector serves Function members on Claude Pro, Max, or Ultra in the United States. Claude is there to help you understand your labs, so consult your physician for any medical decision.